A language-learning app has accumulated features pinned to different Claude versions over time. Before adding a token-spending control to the shared request builder, the maintainer needs an allowlist of model IDs that accept it.

That control is the effort parameter (`output_config.effort` in the Messages API), which sets how many tokens Claude spends when responding. These models support it:

- Fable: `claude-fable-5-2`, `claude-fable-5-1`, `claude-fable-5`
- Mythos: `claude-mythos-5-2`, `claude-mythos-5-1`, `claude-mythos-5`, `claude-mythos-preview`
- Opus: `claude-opus-5-6`, `claude-opus-5-5`, `claude-opus-5`, `claude-opus-4-8`, `claude-opus-4-7`, `claude-opus-4-6`, `claude-opus-4-5-20251101`
- Sonnet: `claude-sonnet-5-6`, `claude-sonnet-5-5`, `claude-sonnet-5`, `claude-sonnet-4-6`
- Haiku: `claude-haiku-5-5`

Being on this list doesn't mean a model accepts every level. `max` and `xhigh` are available on most of these models but not all: Claude Opus 4.6, for example, supports `max` and doesn't support `xhigh`. The allowlist should therefore be paired with a check on the level.